Eight module quizzes and one final assessment quiz add up to the nine checkpoints in a Claude Academy course about using Claude on Vertex AI. Every topic module, from accessing Claude with the API through agents and workflows, finishes on a quiz, and a completion badge appears at the very end of the outline. The course with this structure is "Claude with Google Cloud's Vertex AI".